An advisor who labels his files however the mood strikes him has the Hendersons coming in. His library holds "Hendersons Q2 60/40" and another entry, under a different client's name, with identical funds.

The `/pre-meeting` skill in Anthropic's Claude for Financial Advisors plugin has Claude match saved portfolios in the analytics platform the way an advisor would rather than by exact string, because advisors name them themselves. "Henderson Family", "Hendersons Q2 60/40" and "Henderson Family — Pre-Meeting 2026-06-24" all count as candidates for the Hendersons.

The entry under the other name is handled differently. A saved portfolio whose name isn't the household's is never used without asking, whatever it holds, since another client on the same model can hold the same funds. At most it appears as a candidate when the advisor is asked which portfolio to analyze.